**Q: I'm new to this. My app is supposed to do things in Zoom on behalf of the people who use it. How does it get their permission in the first place?**

It uses User Authorization, known more widely as the authorization code flow. The Zoom plugin's zoom-oauth skill names it as the flow for apps that act on behalf of users. Your app begins by redirecting the person to Zoom's authorize URL with your client ID and a redirect URI, the address Zoom returns them to:

```
https://zoom.us/oauth/authorize?response_type=code&client_id={CLIENT_ID}&redirect_uri={REDIRECT_URI}
```

The user signs in and grants permission. Zoom then redirects to your `redirect_uri` and places the authorization code in a query parameter named `code`:

```
https://example.com/?code={AUTHORIZATION_CODE}
```

Your app exchanges that code for tokens in the next step.